**Questions and answers: programmatic tool calling and token counts**

*How does programmatic tool calling shrink Claude's input?*
Claude writes a script that calls your tools, and the code execution tool runs it in a container. The tool results stay with the script. If an agent fetches 40 timesheets, Claude receives the script's short printout instead of 40 documents.

*Where can I use it?*
It runs on the Claude API, on Claude Platform on AWS, and on Microsoft Foundry deployments hosted on Anthropic. Check the model as well, because Claude Haiku 4.5 doesn't support the feature.

*Do my tool descriptions need to change?*
Yes. A script has to parse each result, so the description should say what shape the result takes. A tool named `get_employee_hours` could be described this way:

```
Returns one engineer's hours for the month as JSON: {"name": str, "billable_hours": float, "utilization": float 0-1}
```

*I also use prompt caching. Is `usage.input_tokens` enough to compare two runs?*
Not by itself. Prompt caching stores the prefix of a Messages API request up to a marked cache point, and once it is on, `input_tokens` excludes that prefix. A request's full input is the sum of `input_tokens`, `cache_read_input_tokens` and `cache_creation_input_tokens`.

*Are tokens the only cost of programmatic tool calling?*
No. Code execution time is billed separately from tokens, so a token comparison doesn't include it.